A **Set by** value of **Anthropic default** for **Allowed network hosts** tells a Claude for Government administrator that the agency has saved no host list for the member being checked. That setting lists the hostnames Claude's tools may reach. To see the value, look the member up and choose **Final only** in the view on the admin portal's **Config** page called **Compare config across levels**.